**New project using files and skills: which beta value do I send?**

*A tutorial I bookmarked sets a beta header before every Claude Files API and Skills API request. I'm starting fresh today. What's the current value?*

There isn't one to send. The Files API and the Skills API are both out of beta and need no beta header, so your tutorial is out of date. The values it probably uses, `files-api-2025-04-14` and `skills-2025-10-02`, still work but return the old beta response shapes.

A single exception involves Claude Managed Agents, which is still in beta. Filtering `files.list` by `scope_id` to see one session's files requires `managed-agents-2026-04-01`. The Anthropic SDK's `client.beta.files` namespace doesn't add that value, so you pass it explicitly on that call.